**Q: Surely Claude Code plays it safe and sends a minimal request when it sees a model name it doesn't know, like our gateway alias? We use `ANTHROPIC_BASE_URL` and forward to Bedrock.**

With that connection it does the opposite. `ANTHROPIC_BASE_URL` selects the Anthropic Messages format, where Claude Code treats your gateway as the Claude API. For a model ID it doesn't recognize, such as a gateway alias, it sends everything that current Claude models accept on the Claude API, including adaptive reasoning, effort, and context management. An Amazon Bedrock or Google Cloud's Agent Platform upstream can reject those fields. The more limited request you describe (fixed-budget thinking, no effort or context management fields) applies to the Bedrock or Agent Platform format and to Claude apps gateway sign-in.